**One analyst needs more headroom than everyone else on her seat tier. How do I single her out in Claude Enterprise without touching the others?**

Create a per-user override, a spend limit that applies to her alone. The Spend Limits API does this with `POST /v1/organizations/spend_limits`, which takes a `scope` naming the user and an `amount` string in minor units (cents for USD). With the Python SDK, a $1,200 limit looks like this:

```python
import anthropic

client = anthropic.Anthropic()

spend_limit = client.beta.organization.spend_limits.set(
    scope={"type": "user", "user_id": "user_01JkLmNoPq"}, amount="120000"
)
```

The scope type must be `"user"`, as the endpoint accepts nothing else. You'll need an Enterprise Admin API key with `write:spend_limits`. If she has a pending increase request, this call won't resolve it, so use the approve endpoint in that case.